**Carrying a change everywhere it belongs in the Anthropic Python SDK**

A change in the anthropic-sdk-python repository often has to land in several places. The `DEPRECATED_MODELS` warning is the example: anything of that kind put on `create` is also needed on `stream`, `parse` and `tool_runner`. Fixes cross between stable and beta code, which means `resources/messages/` and `resources/beta/messages/`, or `lib/streaming/_messages.py` and `_beta_messages.py`. They likewise cross between a sync class and its async counterpart, which the repository's CLAUDE.md calls twins.